A prompt moved from a model older than Claude Opus 4.7 to Claude Fable 5 or Claude Mythos 5 comes out about 30% larger in tokens, although its text is unchanged. That figure is approximate, since content and workload shape determine the real difference. The cause is the tokenizer: both models use the one that first shipped with Claude Opus 4.7. To get actual numbers for your own prompts, call the token counting API with `model: "claude-fable-5"`.